**Full or lite: which checks apply to a claude-api eval report?**

The claude-api skill's `/claude-api build-eval` workflow has two report builders, and the verification you perform depends on which one ran. The choice is made by file presence: `build-report.mjs`, the full builder, is used if it exists, and `build-report-lite.mjs` otherwise.

```bash
R="<base directory>/shared/evals/report"   # "Base directory for this skill", shown when the skill loads
B="$R/build-report.mjs"; [ -f "$B" ] || B="$R/build-report-lite.mjs"
node "$B" .claude/hillclimb/<flow>/
```

**If the lite builder ran,** the checklist is short. Confirm that the header gives the variant count and case count you expect, and that each per-variant column is filled with numbers. A blank column has two possible causes. Either `grade` is not a `{metric_id: number}` dict, or every rep (repeated run of a case) ended with a non-ok `status`.

**If the full builder ran,** the viewer has more to inspect, including the Transcripts tab. Open at least two examples there. A well-formed trace displays the system prompt as a collapsible card, user and assistant turns as distinct bubbles, and each tool call and result as a card of its own. When a transcript looks wrong, `build-report.mjs <flow> --check` runs the trace lint and skips rendering.

**If only the baseline variant exists,** either builder gives you a pure eval viewer centered on a per-case table. The difference is how you reach the conversations: the full report has click-through transcripts, while the lite report links to the trace files.